`output_format` and `resume` are two `ClaudeAgentOptions` fields in the Python Claude Agent SDK. `output_format` asks for a reply matching the schema you pass in. `resume` carries continuity between runs: give it `None` on a cold run and the previous run's session id on a scheduled follow-up. Run summaries in the Claude Cookbook scheduled repository reviewer show a `StructuredOutput` entry; it comes from `output_format` rather than from the tool lists, and it only carries the reply.

```python
output_format={"type": "json_schema", "schema": schema},
resume=resume_session_id,  # None on a cold run
```